**Can I see when each agent version was updated?**

*I'm putting together a little changelog for my team, one line per revision of our Claude agent with a date beside it. We use Managed Agents with Go. Do I have to record timestamps myself?*

There's no need, since the version list carries them. For a Claude Managed Agents (beta) agent, every item yielded by the Go SDK's `client.Beta.Agents.Versions.ListAutoPaging` iterator has a `Version` number and an `UpdatedAt` timestamp. Format the timestamp with `version.UpdatedAt.Format(time.RFC3339)`, using Go's standard `time` package:

```go
iter := client.Beta.Agents.Versions.ListAutoPaging(ctx, agent.ID, anthropic.BetaAgentVersionListParams{})
for iter.Next() {
    version := iter.Current()
    fmt.Printf("Version %d: %s\n", version.Version, version.UpdatedAt.Format(time.RFC3339))
}
if err := iter.Err(); err != nil {
    panic(err)
}
```

That prints one line per version, with the number followed by an RFC 3339 time.